# Code review: organization design systems on a bootstrap server for Claude Desktop on 3P

This change configures design systems (brand folders that Claude follows for designs and slides) for Claude Desktop on third-party (3P). The marketplace's `.claude-plugin/marketplace.json` is correct:

```json
{
  "name": "acme-brands",
  "owner": { "name": "Acme" },
  "plugins": [
    { "name": "acme-design-system", "source": "./acme-design-system" }
  ]
}
```

Both names are free of spaces, `owner.name` gives the company or team, and `source` is the plugin's folder. Keep that folder in the same repository, because a Git submodule isn't allowed.

The submitted configuration has two errors:

```json
{
  "allowedPluginMarketplaces": [
    { "source": "github", "repo": "acme/brands", "ref": "main", "credentialKind": "userGit" }
  ],
  "artifactsDesignSystemPlugins": ["acme-design-system@brands"]
}
```

**Error 1: `ref` names a branch.** It must be a full 40-character commit. A tag isn't accepted either. For a Git marketplace, the word `unpinned` beside the plugin's name in `main.log` means that `ref` needs the full commit.

**Error 2: the identifier uses the repository's name.** In `plugin@marketplace`, both halves come from marketplace.json, so the second half is `acme-brands`.

The corrected version:

```json
{
  "allowedPluginMarketplaces": [
    {
      "source": "github",
      "repo": "acme/brands",
      "ref": "3f9c1a7be04d52816f0c9d3e8a7b64125de0f983",
      "credentialKind": "userGit"
    }
  ],
  "artifactsDesignSystemPlugins": [
    "acme-design-system@acme-brands"
  ]
}
```

**Notes for later changes.** Order matters in `artifactsDesignSystemPlugins`: the first entry is the organization's default, so add new design systems below it unless the default should change. The same two keys work in MDM, but an MDM profile needs each list written as a string.